# The tool call frame in Inference hooks

Inference hooks, available only to Claude Enterprise organizations, let an organization run an AI security server: an HTTPS service that Anthropic calls with signed requests, called frames, and that answers each one with an allow or deny verdict. A prompt frame carries the conversation up to a model call. A tool call frame follows when Claude's response contains tool calls.

Anthropic sends one such frame listing the calls, with `type` set to `"tool_call"`. The verdict applies to the frame as a unit. If the frame lists three calls, the server allows all three or denies all three.

Delivery works as it does for prompt frames: the endpoint, headers, signature and top-level fields are the same. When `session_id` is set, the two frames carry the same value. Each has a separate `request_id`, and both identifiers are opaque.

The `messages` array is short. It contains only the `assistant` message that Claude just produced, made of any `text` blocks and one `tool_use` block per listed call, in the order the model produced them. Earlier turns already traveled in the prompt frame sent before that model call. Read the last entry of the array, because the protocol may later place earlier messages ahead of it.

Every `tool_use` block in this frame includes `tool_info`, an object saying who runs or provides the tool. It doesn't describe what the tool can reach. Only `type` is guaranteed. Unknown or inapplicable fields are omitted and never `null`, so `{"type": "client"}` is a complete `tool_info`.

Two cases change how many frames arrive. Code that Claude runs in the code execution tool can itself call tools, and those calls come in separate tool call frames before they run. Some tool calls might also be left out, and a response containing only such calls produces no tool call frame.